# Questions and answers on storing MCP Events cursors

These answers concern clients of the Events extension for the Model Context Protocol, per SEP-3415 (created 2026-10-05, status Final). A cursor is the server's opaque marker of a place in the event stream.

**A webhook payload arrived with no `cursor` field. Is it malformed?**
No. An absent `cursor` MUST be handled identically to `cursor: null`, and a receiver MUST NOT fail because of it. The field is optional and nullable in requests, responses and delivered payloads. An emit-only server without replay history remains conformant if it never sends the field.

**Must a first request spell out `cursor: null`?**
A client with nothing persisted can omit it on subscribe or poll.

**What should be stored when the server returns `null`?**
Nothing. The client MUST NOT persist it or attempt replay from it. Servers MAY return `null` in any delivery (poll result, `notifications/events/event`, `notifications/events/active`, webhook payload) for an event type that does not support replay, typically one whose upstream is push-only with no addressable history. On reconnect or resubscribe the client sends `cursor: null`, and events from the gap cannot be recovered.

**How does a stored cursor stay usable when no events occur?**
Each mode supplies updates in quiet periods, so the cursor does not drop out of the upstream's retention window. Poll responses always carry `cursor`, even with an empty `events` list. Push carries it on the heartbeat. Webhook carries it on every `events/subscribe` refresh response.

**Could saving a refresh cursor skip an event still in flight?**
No. It is the same watermark found in delivery payloads and is never ahead of unacknowledged events. All three quiet-period values may be persisted just like one from a delivered event.